Staging and production for a workout-coaching app share the same backup-model settings, yet only production's backup answers come back at the quick pace. Both send `speed: "fast"` requests to the Claude API with server-side fallback, which retries a refused request on another model, and both use this TypeScript entry:

```typescript
{ model, speed: null }
```

The difference is the beta version. Staging sends `server-side-fallback-2026-07-01`, under which `null` means standard speed. Production still sends `server-side-fallback-2026-06-01`, under which `null` counts as not set. An unset entry runs fast where fast mode is available on that model and has room, and at standard speed otherwise.

To align them, move production to `server-side-fallback-2026-07-01`, or write `speed: "standard"` on the server-side entry, which selects standard speed.